**Why would checks halt partway through a busy day?**

*Planning for a big launch. If self-hosted Claude Managed Agents produces a flood of sessions, could risk detection stop before it's finished, and at what point?*

Yes, it can stop. Risk detection in self-hosted Claude Managed Agents has a daily spend limit of $2,000 USD, and checks stop when the day's spend reaches that figure. The amount is calculated at list prices. What gets counted is the review work: every review is a call to Claude Haiku 5.5 made through your server's inference provider. If you expect launch traffic to push spend toward $2,000 in a day, an administrator can select fewer agents for review.